Eleven specialized skills span the path from adding tracing to an agent's code, through systematic evaluation, to targeted fixing of issues with regression tests. That path is what the Claude marketplace listing calls the full agent improvement loop, and the 11 skills come packaged in one plugin for Claude Code: MLflow Skills, which uses MLflow's open-source observability and evaluation platform and needs MLflow 3.8+.